Before trusting any replay numbers for a language-exchange matching assistant on Claude Sonnet 5.5, its developer wants evidence that the API is really verifying replayed reasoning. A clean result means little if nothing was being checked.

`drop_block_probe.py --self-test` supplies that evidence. It is a three-request proof that the preserved-thinking check, which matches each `thinking` block against the conversation before it, is running. When the check is not running, it exits non-zero, so a shell script can halt on that status.

Setup is small. The probe and its companion `prefix_diff.py`, both shipped with the `claude-api` skill's preserved-thinking migration workflow, are dependency-free Python 3 with no packages to install. Only the probe's live modes need credentials, so `prefix_diff.py` runs without any. Neither script prints credentials.